**Q: A few projects got left behind in standalone Claude Design when we moved everything to Claude. I've fixed the roles since. Will a second run create duplicates?**

Work that already moved won't be moved twice. After fixing roles or files, click "Move what's left," found in the banner or in the Claude Design menu on the Artifacts page. It moves the remaining work and skips anything that's already moved.

One case does leave you with two similar items. If someone rebuilt a project by hand in Claude while the original was still waiting in the standalone version, the original still moves and arrives as a separate artifact. The rebuilt one doesn't change.